**I planned to hash each request body to catch duplicates on my Inference hooks endpoint. Is there something built in?**

There is, so the hash is unnecessary. Deduplicate on the `webhook-id` request header, which serves as the idempotency key for Inference hooks, a feature only for Claude Enterprise organizations. Two properties make it suitable. Every delivery from Anthropic to your AI security server (the HTTPS service that returns allow or deny verdicts) has its own unique value. And when Anthropic retries, the retry repeats the original value.

Retries are narrow: Anthropic tries again exactly once, after 100ms, and only if the connection attempt failed. After your server has responded, the exchange is never retried. A `webhook-id` you have already seen identifies the same delivery, not a new one.